**Start from working code or assemble a sign maker's rig?**

A sign-making workshop wants Claude to operate its vinyl cutting program. The developer has an API key and a free weekend, and can't tell whether to write everything from scratch.

For a first run of computer use, there is a reference implementation: `computer-use-demo` in the `anthropics/claude-quickstarts` repository on GitHub. It ships with every component that Claude needs to use a computer.

Building a custom environment is also an option, and it takes four pieces:

1. A virtualized or containerized environment suited to computer use with Claude.
2. Code that implements the tool's actions, such as `screenshot` and `left_click`.
3. An agent loop that talks to the Claude API and runs the `tool_use` results through that code.
4. An API or UI through which a user's input, here a cutting job, starts the loop.